**Q: We're a Microsoft Copilot shop. What's the route for using S&P Global Plugin skills there?**

The skills in the S&P Global Plugin are markdown files, and for Microsoft Copilot its README says to paste the skill content into a custom prompt or a system instruction. Which of those applies depends on your Copilot configuration, such as M365 Copilot or Copilot Studio. The README adds that enterprise deployments via Copilot Studio allow uploading knowledge sources directly. The skill files themselves come from the plugin in the anthropics/financial-services GitHub repository.